**Q: I'm the Primary Owner of a Claude Team plan. As the top role, I can request audit logs and manage data retention, correct?**

Not on a Team plan. Requesting audit logs and managing data retention controls are Claude Enterprise plan-only permissions, so your role isn't what stands in the way; the plan is. Even a Team plan's Primary Owner doesn't hold them.

On an Enterprise plan, both permissions belong to Owners and the Primary Owner only. Enterprise Admins and Users can neither request audit logs nor manage data retention controls, so an Admin who wants either done has to ask an Owner or the Primary Owner.